`agent_identity.direct.audiences` defines the receivers of agent identity tokens in the self-hosted Claude Managed Agents settings file. Each `audience` is an `https://` URL naming one receiver (an MCP server or gateway), and its `urls` are the URL prefixes of the MCP servers that can get a token for it.

```yaml
agent_identity:
  issuer: https://agents.example.com
  key_file: /run/cma-server/agent-identity/signing-key.pem
  direct:
    audiences:
      - audience: https://mcp-gateway.example.com
        urls:
          - https://mcp-gateway.example.com
```

List the receiver's hostname in `mcp.allowed_hostnames` as well.